**Retrieving unified Claude chats and Claude Docs documents**

How does a Claude Enterprise organization retrieve chats from the unified Claude experience? It calls the chat endpoints of the Compliance API with the Compliance Access Key it already holds, and those chats are returned in addition to the ones the endpoints already covered. Getting a Claude Docs document in Word format also goes through the Compliance API, which can download such documents as Word files. Each capability dates from October 8, 2026, and each is in beta.